**Q: I'm new to Claude Code plugins and like to know where things come from before I install them. Who wrote the CLAUDE.md Management Plugin?**

Isabella He of Anthropic is the author of the CLAUDE.md Management Plugin. The plugin sits at `plugins/claude-md-management` in the `claude-plugins-official` GitHub repository, under `/plugins`, the folder for internal plugins developed and maintained by Anthropic. It offers the `claude-md-improver` skill and the `/revise-claude-md` command for maintaining CLAUDE.md files.

The repository also carries a general warning: make sure you trust a plugin before installing, updating or using it. Anthropic says there that it does not control what MCP servers, files or other software plugins include, and cannot verify that they will work as intended or won't change.